Lena, a finance analyst at a logistics company, keeps her research in a folder on her laptop. She wants Claude to read it and drop a finished deck and workbook onto the same machine. Her habit is to quit every application before lunch, and she also assumes that the number crunching happens on the laptop itself.

Two details of Claude Cowork, the workspace in Claude, matter to her. When she starts a task from the Claude Desktop app, Claude reaches her local files through that app while it is open, and it saves deliverables to her computer the same way. She should therefore leave Claude Desktop running over lunch. Her assumption about processing is also mistaken: the files that Claude uses are processed on Anthropic's servers, even though they are stored on her laptop.